`eas-simulator` is a skill in the Expo plugin for Claude that runs and controls a user's app on a remote iOS or Android simulator hosted on EAS cloud. It is labeled as a paid EAS service. The skill's description says to read it before running any `eas simulator:*` commands, because it has their current syntax.